A healthcare scheduling startup sets five labels on a Claude project in one call: team, product, region, stage and customer. The call returns `400` with `invalid_tag_value`, and the developer can't tell which of the five is wrong.

This is how project tags errors work in the Claude Admin API (beta, header `ce-project-tags-2026-10-09`). Errors that carry `error.details.error_code` state the kind of problem but don't say which tag caused it. To find the culprit, send the tags one at a time and see which request fails.

These single-tag requests are real writes. Each request that the API accepts takes effect, so the project can end up with only some of the tags. If four succeed and one fails, the project carries those four. The developer then corrects the failing value and sends it to complete the set.